# How to Enroll a Project in OSS Scanner

OSS Scanner is Anthropic's opt-in vulnerability scanning service for open-source projects. It became available on Oct 8, 2026. These steps describe how a project joins and what to expect afterward.

**1. Consider whether the project fits.** Anthropic offers the service to projects that have a critical impact on infrastructure and user security. Each project's eligibility is decided individually, case by case.

**2. Confirm that you are a core maintainer.** Enrollment is done by the core maintainers of an eligible project.

**3. Open a pull request.** The way to enroll is a pull request to the OSS Scanner repository on GitHub. A pull request is a proposed change submitted to a repository, and here it serves as the enrollment step.

**4. Prepare to check the reports yourself.** After a project joins, it is scanned by Anthropic's strongest models, Claude Mythos among them, and the reports are delivered straight from the model. No person reviews or triages them first. Anthropic states both sides of this arrangement: skipping human review lets scans run faster and more often, and it also means a report can be wrong. A maintainer reading an OSS Scanner finding is therefore looking at model output that nobody has vetted on the way.